Who parses the JSON when Claude answers according to a raw schema? In the Python pattern for structured outputs, your code does: it finds the text block and calls `json.loads()` on it after `client.messages.create()` returns. In the TypeScript pattern the SDK does, and the object is waiting in `response.parsed_output`:

```typescript
const response = await client.messages.parse({
  model: "claude-opus-5-6",
  max_tokens: 1024,
  messages: [{ role: "user", content: "John Smith wants a demo." }],
  output_config: { format: jsonSchemaOutputFormat(schema) }
});
```

The TypeScript pieces responsible are the `jsonSchemaOutputFormat()` helper and `client.messages.parse()`.